**Clearing old tool output no longer passes**

A web-scraping agent for price comparison has the API drop stale tool results to keep its context small. The developer then adds server-side conversation storage to cut upload size, and requests begin failing with 400.

The clearing is context editing, and the storage is message threads, a Messages API beta (`thread` parameter, header `message-threads-2026-08-12`). Threads accept a single context editing configuration: `clear_thinking_20251015` with `keep: "all"`.

A request with `thread` returns a 400 error when it uses:

- `clear_tool_uses_20250919`
- `clear_thinking_20251015` with any other `keep` value
- `clear_thinking_20251015` with `keep` left out

The scraper therefore has to choose. It can remove `clear_tool_uses_20250919` and keep the thread, or keep that edit and send the full conversation without `thread`. If it uses the thinking edit on a thread, it must write `keep: "all"` explicitly.